`target/Q9NZQ7.a3m` is a multiple-sequence alignment for the PD-L1 design construct in the Binder Gauntlet sample in Anthropic's life-sciences repository. The fetch script does not download it. It is needed if one of the user's predictors uses an alignment for the target side, and in that case the user builds it before the session with that predictor's own alignment tooling. The sample README describes this as "the one step that may need the network."